**Typing a session mention without the picker**

An `@` session mention in Claude Code (v2.1.232 or later) identifies which of your sessions should receive a cross-session message. The typeahead picker is optional: you can type the mention, such as `@api-worker`, directly in your prompt. When more than one live session answers to the name you mentioned, Claude asks which one you mean before it sends the message.